**Can I drop the beta header now that computer use has a stable toolset?**

*I heard it's out of beta. My app still calls Claude Opus 4.7.*

Keep it. Claude Opus 4.7, Claude Opus 4.6, Claude Sonnet 4.6, and Claude Opus 4.5 support computer use (screenshot, mouse, and keyboard control) only through the `computer_20251124` tool version, not the `computer_toolset_20260801` toolset. That version requires the beta header `computer-use-2025-11-24` on every request.

In the SDKs, use the beta namespace and pass the value through `betas` (`Betas` in C# and Go, `.addBeta()` in Java, `.add_beta()` in Rust). Bash or text editor tools in the same request don't need the header. Note that Claude Opus 4.5 is deprecated on Anthropic-operated platforms.